**The `aws_region:` keyword of Ruby's Bedrock client**

`aws_region:` sets the AWS region explicitly when `Anthropic::BedrockClient.new` builds a Ruby client for Claude on Amazon Bedrock (`bedrock-runtime`). Called with no arguments, the constructor resolves the region from the `AWS_REGION` environment variable. Here an explicit region accompanies the US regional model ID:

```ruby
require "anthropic"

client = Anthropic::BedrockClient.new(aws_region: "us-west-2")

message = client.messages.create(
  model: "us.anthropic.claude-opus-4-6-v1",
  max_tokens: 256,
  messages: [{role: "user", content: "Hello, world"}]
)
```

`global.anthropic.claude-opus-4-6-v1` gives global cross-region inference instead. Pin an SDK version from before API version `2026-10-21`, which models numbered 4.6 or lower don't support on Bedrock and can reject with a 400 error.